An admin who sees Chat and Chat + Claude Code as the seat choices in Claude is on the usage-based Enterprise plan with two seat types. A lone seat type named Enterprise points to the usage-based Enterprise plan with a single seat type. Premium and Standard are shared by two plans, so they indicate either the Team plan or the seat-based Enterprise plan.